**My app treats every returned response as a finished turn. With programmatic tool calling, the script Claude wrote has surely completed by the time I get a response, right?**

Not when the response ends with `stop_reason: "tool_use"`. In programmatic tool calling on the Claude API, where code written by Claude calls your tools from a code execution container, that stop reason means the script is paused partway through. It can complete only after you return the tool result.

Two parts of the response describe the pause. One is a `container` ID. The other is a `tool_use` block for the requested tool, and its `caller` field identifies the code execution run that made the call. Run the tool, send back its result, and the code resumes. This applies with code execution version `code_execution_20260120` or later.